**Halting agent sessions on a sandbox host**

An operator running the openshell-policy reference from anthropics/claude-quickstarts may need to halt one Claude Managed Agents session, or every session belonging to an agent, an environment or a profile, or all work on the host. One command handles each of these scopes, chosen by `--session`, `--agent`, `--environment`, `--profile` or `--all`, with a reason attached:

```sh
agentpolicy stop --session sesn_... --reason "what happened"
```

Seeing which stops are active, and which ledger file records them, is the job of `agentpolicy status`. Undoing one takes `agentpolicy resume --session sesn_...`, which lifts the stop of that scope. The README calls `agentpolicy stop` the kill switch.